The beta header `managed-agents-2026-04-01` is required for the agent toolset, the built-in shell, file and web tools of Claude Managed Agents. Like other beta headers on Claude Platform, it gives access to experimental features and new model capabilities before they become part of the standard API. Do not confuse it with `agent_toolset_20260401`, the separate identifier that enables the full toolset when you create an agent.